A family-history researcher tells her genealogy assistant that a birth year she typed three questions ago was wrong. The developer's first idea is to find that old message in the list and overwrite the year. The assistant uses the Python SDK for the Claude API, `claude-opus-5-6`, adaptive thinking and an archive lookup tool.

Overwriting is the wrong move. Under preserved thinking, each thinking block in the conversation is tied to what came before it, so earlier messages shouldn't be edited. The history of an agent with thinking is append-only. The correction goes in as a new message at the end:

```python
messages.append(
    {"role": "user", "content": "Correction: she was born in 1894, not 1849."}
)
```

The assistant's own responses stay untouched as well. If a tool loop edits or rebuilds thinking blocks, the API returns a 400 error.